Six capability groups make up what an agent can do with email through one connector in the Claude marketplace: managing inboxes, handling messages, working with conversation threads, searching, preparing drafts and retrieving attachments. All six are offered over MCP, so the agent reaches each of them through tool calls. The connector is AgentMail, which gives AI agents email inboxes of their own.